Auditing an Agent Skill means reviewing every file bundled in it before use: `SKILL.md` (the Skill's required instruction file), scripts, images and any other resources. The audit must be thorough, and extreme caution is required, whenever a Skill comes from an untrusted or unknown source. The reviewer looks for unexpected network calls, unusual file access patterns and operations that don't match the Skill's stated purpose. Treat adding a Skill for Claude like installing software, and take extra care when it will be integrated into production systems that have access to sensitive data or critical operations.